# Escape in a Claude artifact

Escape moves you outward one step at a time in a new Claude artifact opened from a conversation. First it closes any open menu, pop-up, or dialog. The next press steps out of what you're working in, such as a text box on a slide or a comment box. Repeated presses eventually bring focus to the artifact panel, which stays open, and a screen reader says "Artifact panel" and the artifact's title. Legacy artifacts, with controls to view code, copy, or download, don't offer this route out of the content.